Splitting rent among housemates with different move-in dates takes careful arithmetic. A developer of a bill-sharing app wants Claude to work through it first, with a reasoning allowance that she picks herself.

Extended thinking does this through `budget_tokens`. On the Claude API's Messages API, it is available for three models: Claude Mythos Preview, Claude Opus 4.5 and Claude Haiku 4.5. In Python:

```python
client = anthropic.Anthropic()

response = client.messages.create(
    model="claude-haiku-4-5",
    max_tokens=16000,
    thinking={"type": "enabled", "budget_tokens": 10000},
    messages=[{"role": "user", "content": "Rent is $2,400 for a 30-day month. Ana stayed 30 days, Bo 20. Split it by days."}],
)
```

The budget has to be at least 1,024 tokens and below `max_tokens`, and it is a target, not a cap. The feature is legacy: it is deprecated for Claude Opus 4.6 and Claude Sonnet 4.6, Claude 4.7 and later models return a 400 error, and adaptive thinking is preferred on any model that accepts both.